# Worked example: stopping Sync automatically in Claude Desktop on 3P

An administrator manages Claude Desktop on third-party (3P) 20.12914.0 through the Enterprise Admin Console. A user reports that a plugin changed overnight.

**The cause.** The user had added the plugin's marketplace outside **Code** after updating the app. From 20.12914.0, such a marketplace has a **Sync automatically** switch that is on by default in the window that adds it. Claude Desktop then updates its plugins after each launch and about once a day afterward, without asking, and new hooks and programs can come along. A marketplace that the user added before the app update has the switch off.

**The options.** `DISABLE_AUTOUPDATER` wouldn't help, since it doesn't stop these updates. Three keys do, and each also stops Claude Code's plugin updates in local Code sessions. The Restricted and Locked down profiles each set at least one.

- `disableAutoUpdates` set to `true` would also end Claude Desktop's own updates.
- `userPluginMarketplacesEnabled` set to `false` would also hide every marketplace that the organization didn't provision and stop loading their plugins.
- `disableNonessentialTelemetry` set to `true` would also end product analytics and Claude Code's other nonessential requests to Anthropic.

**The choice.** The administrator wants app updates and user marketplaces to continue, so the telemetry key fits. In the console, they turn on **Block nonessential telemetry** on the **Telemetry & updates** page. With a bootstrap server, that key would have been `true` by default.

**What remains.** The user can't revive the sync with `FORCE_AUTOUPDATE_PLUGINS`. That setting, in the user's own Claude Code settings, does turn Code session updates back on. Code sessions that began before the key reached the device can also still update plugins.